Six tool calls spread over four tool-calling responses average 1.5, which is above the 1.0 mark that indicates parallel tool use is working on the Claude API. Text-only responses stay out of the denominator. In the Python SDK, gather the Message objects from `client.messages.create` into `messages`, filter for those holding a `tool_use` block, count those blocks, and divide:

```python
tool_call_messages = [
    msg for msg in messages if any(block.type == "tool_use" for block in msg.content)
]
total_tool_calls = sum(
    len([block for block in msg.content if block.type == "tool_use"])
    for msg in tool_call_messages
)
avg_tools_per_message = (
    total_tool_calls / len(tool_call_messages) if tool_call_messages else 0.0
)
print(f"Average tools per message: {avg_tools_per_message}")
```

The final figure is stored in `avg_tools_per_message`.